**Does a 403 on group deletion have its own error code?**

*So I was tidying up our Claude Enterprise access groups with a script, and one delete call came back 403. I'd only written handling for 400s because I thought those were the only special cases. Did I miss one?*

Yes, there's one more. The Claude API's Delete RBAC Group endpoint, `DELETE /v1/organizations/rbac_groups/{rbac_group_id}`, can respond with HTTP status 403 and the error code `sandbox_egress_restricted`. That string appears in `error.details.error_code` of the response body, the same field that holds the endpoint's 400 codes, so check there to confirm it's what you got. General HTTP errors are possible on this method as well. The RBAC (role-based access control) Groups API is for Claude Enterprise organizations only.